A cloud cost analyst supports teams in several AWS regions. She notices that their Claude Code model IDs start differently, some with `eu.` and some with `apac.`, although nobody typed those in.

On the Amazon Bedrock Invoke API, Claude Code resolves its built-in default models to cross-region inference profile IDs, and it picks a preferred prefix from the resolved AWS region:

| AWS region | Preferred prefix |
| :- | :- |
| `us-gov-*` (AWS GovCloud) | `us-gov.` |
| `us-*` | `us.` |
| `eu-*` | `eu.` |
| `ap-*` | `apac.` |
| Any other region | `global.` |

She should read the table as a preference and not a guarantee. For instance, when Claude Code can list the account's inference profiles and a model has none under the preferred prefix, it uses any matching profile.